An editor in a research publishing team notices that each analyst credits data differently under their exhibits. One table in the current draft draws on company filings, a data vendor and the firm's own forecasts, and she is unsure how to word the credit.

The initiating-coverage skill's report template, in the equity-research plugin of Anthropic's anthropics/financial-services repository, supplies two wordings for the source line that ends every figure. The standard one is:

```
Source: Company data, [Firm Name] estimates.
```

For tables with multiple data sources, the template uses a line such as:

```
Source: Company filings, FactSet, [Firm Name] estimates.
```

`[Firm Name]` is a placeholder for the firm publishing the report. Her mixed table follows the second pattern, which lists each data source in turn and ends with the firm's estimates. Ordinary charts take the standard line.